When an app uses Server-to-Server (S2S) OAuth with Zoom Whiteboard MCP and its token is missing the expected scopes, the failure can appear at runtime as an invalid-token message. The Zoom plugin, a partner-built Claude plugin in anthropics/knowledge-work-plugins, describes the following text as one possible shape of that error rather than the only one:

```text
Invalid access token, does not contain scopes:[whiteboard:read:admin,whiteboard:read]
```